EasyGerber is a plugin listed in the Claude marketplace, at claude.com/marketplace/plugins/easygerber. Its listing describes it in one line as "AI PCB design, layout, and routing", where PCB stands for printed circuit board. The listing carries an "Add to Claude" link, which is how a user adds the EasyGerber plugin to Claude.